**We're porting our Claude Fable 5.2 Ruby chatbot to a provider that lacks server-side fallback support. What changes in the code?**

The retry after a refusal moves into the Anthropic Ruby SDK. Make three changes. Drop the `fallbacks` parameter from your requests. Create the client with `Anthropic::BetaRefusalFallbackMiddleware`, giving it that provider's model ID for the fallback model. Then build one `Anthropic::BetaFallbackState.new` per conversation and pass it through `request_options:` on each `client.beta.messages` call in that conversation.

```ruby
client = Anthropic::Client.new(
  middleware: [Anthropic::BetaRefusalFallbackMiddleware.new([{model: fallback_model_id}])]
)

state = Anthropic::BetaFallbackState.new  # one per conversation

response = client.beta.messages.create(
  model: primary_model_id,
  max_tokens: 16000,
  messages: messages,
  request_options: {fallback_state: state}
)
```

Here `fallback_model_id` holds the ID that your provider uses for the fallback model.